An `x-mcp-header` value, which names the `Mcp-Param-{name}` HTTP header for an MCP tool parameter, must satisfy syntax rules in Model Context Protocol proposal SEP-2243 (created 2026-02-04, Final, Streamable HTTP transport). It MUST NOT be empty. It MUST match the HTTP field-name token syntax, `1*tchar`, from RFC 9110 Section 5.1. It MUST NOT contain control characters, including carriage return (`\r`) or line feed (`\n`). `"x-mcp-header": "Region"` is a valid example. The SEP preserves the accepted design, while the current MCP specification carries the authoritative requirements.